Label rules and path rules should sit in separate `access_policies` statements, because Claude Office add-in versions that predate path matching discard any statement containing it, and separation keeps the label rules working there. Path matching has other limits. It ignores uploads, which have no path, and looks only at the open document. Unsaved documents, and those whose path Office can't report, escape a `deny` but are refused by an `allow` list. A file saved elsewhere is judged by its new location when the pane regains focus. The identifier type in question is `file_path`.